Seeing which users, groups and organization-wide grants are on a Claude project takes one command-line request. Set `PROJECT_ID` to a project ID such as `claude_proj_abc123`, set `ANTHROPIC_COMPLIANCE_API_KEY` to the key, and run:

```bash
curl https://api.anthropic.com/v1/compliance/apps/projects/$PROJECT_ID/collaborators -H 'anthropic-version: 2026-10-21' -H "Authorization: Bearer $ANTHROPIC_COMPLIANCE_API_KEY"
```

With no query parameters, the response holds at most 20 entries. This GET request reaches the List project collaborators endpoint of the Claude Compliance API.